# Worksheet: sorting four custom tools by how they should answer

A team runs an operations agent on the Claude Messages API with `claude-opus-5-5`. For each custom tool, meaning a tool that the application itself executes, the team picks between an ordinary result and async tools. With async tools, the application replies to a slow call at once and delivers the outcome in a later message.

| Tool | Typical duration | Choice |
| --- | --- | --- |
| Look up a ticket | Seconds | Ordinary result |
| Read a config file | Seconds | Ordinary result |
| Run the integration tests | Minutes | Async |
| Deploy through another system | Minutes | Async, after a safety review |

**The two quick tools stay ordinary.** Delivering a result later usually adds a request and a response. For work that finishes in seconds, one plain result is simpler.

**The two slow tools move.** Suppose Claude Opus 5.5 asks for the ticket lookup and the integration tests together, and both use ordinary results. The ticket is ready almost immediately, yet Claude receives nothing until the tests return. A user who types a short question in the meantime can wait minutes for a reply. Answering the test call right away removes that stall.

**The deploy row carries a condition.** Safe handling of async output should be worked out before any code is written. It is relevant whenever a tool returns text from outside the team's control, and it matters most for risky steps such as a deploy or a payment.

**One question precedes the whole table.** On the Messages API, the team's own application runs the tool loop. Async tools are also offered in Claude Managed Agents, where Anthropic runs that loop, so a team that doesn't want to operate one can look there.